**Why the deployment has to be configured in code**

Someone setting up a Claude Managed Agents (beta) deployment in the Console will find no way to add memory once a self-hosted environment is the target. The capability exists, but it is reached through the API or an SDK instead of the form. Deployments inherit the restriction that applies to sessions on environments where you run the tools: exactly one resource type is accepted, and it is `memory_store`. On Claude Platform on AWS and Claude Models on Google Cloud (Anthropic managed), self-hosted sessions lack even that one.